**Upgrade step before enabling async tools on helper-based clients**

If your code doesn't answer tool calls by hand but hands them to a helper, one task comes before turning on async tools in Claude Managed Agents (beta): move to the latest version. This applies to clients built on the session tool runner and to those built on `EnvironmentWorker`. To learn how many calls these helpers run simultaneously, look at their concurrency option, named `maxConcurrentCalls` in TypeScript, `MaxConcurrentCalls` in Go, and otherwise `max_concurrent_calls`.